The Migration starter kit is a resource that Anthropic points to in its July 16, 2026 guide "How Anthropic runs large-scale code migrations with Claude Code." It is a generalized template of the migration process the guide describes. Anthropic notes that the kit is not what the featured ports ran on, meaning neither Jarred Sumner's Zig-to-Rust port of Bun nor Mike Krieger's Python-to-TypeScript port.